A product designer has tweaked her agent's system prompt and fears that re-running setup will leave her with a second, duplicate agent. With the `ant` CLI, as used in the docker-memory demo of Anthropic's claude-quickstarts repository, that doesn't happen. She edits the agent's file, `agents/memory-demo.md`, and runs `ant apply` again, which publishes a new version of the same agent. This works because `claude-lock.json`, written by the first apply, remembers which resources the files became.

She may notice that the file never shows up in the repository's changes. The claude-quickstarts repository ignores `claude-lock.json`, since every reader creates their own resources. For a project of your own, the docker-memory README says to commit it.